**Troubleshooting Claude for Education: Four Common Problems**

These entries apply to students who use Claude through a university-sponsored Claude for Education account.

**Problem: Logging in with SSO (single sign-on) doesn't work.**
*Background:* The SSO configuration is managed by the Primary Owner or Owner of the account.
*Fix:* Contact your university's dedicated support channel, which is the place to troubleshoot SSO and login issues.

**Problem: A warning shows how many messages remain.**
*Background:* Claude has a usage limit. It varies with the length of your messages, the files you attach and the length of the conversation. Warnings appear before you reach the limit.
*Fix:* Treat the first warning as the moment to review how you are using your messages, keeping those three factors in mind.

**Problem: An error mentions a length limit.**
*Background:* This is different from the usage warning. Your prompt has exceeded Claude's available context window, the amount of material that Claude can take in within a conversation.
*Fix:* Either shorten the prompt or its attachments, or start a new conversation.

**Problem: Earlier conversations aren't in the university-sponsored account.**
*Background:* If your university email was already tied to a Claude account, you now have two accounts, and you select between them when you log in. Data can't be migrated between them.
*Fix:* Choose the previous account at login to reach it. To have the material in the sponsored account, export your data from the previous account and upload the JSON conversation data to the new one.